Four values come straight off a claimed work item when a Go worker services it for a self-hosted Claude Managed Agents environment. `item.ID` fills `WorkID`, `item.EnvironmentID` fills `EnvironmentID`, `item.Data.ID` fills `SessionID`, and `item.Secret` fills `WorkSecret`, which memory stores depend on. The fifth field, `EnvironmentKey`, holds your environment key. When a webhook triggered the work, the servicing happens in a goroutine off `context.Background()`, as the session run outlasts the delivery timeout. The struct is `environments.HandleItemOptions`, passed after `ctx` to `worker.HandleItem`.